Every time his practice agent produces a renewal briefing, Kwame opens the meeting notes in a second window and checks each statement himself. He is a solutions architect working through the Account Intelligence breakout in Anthropic's `anthropics/agent-sdk-workshop` repository, and he would like a second check built into the agent.

The breakout suggests an experiment for this under component selection: add the `verifier` sub-agent. A sub-agent is a helper that works alongside the main agent, and here its job is to fact-check claims against the account's interaction history (quarterly business review notes and support touchpoints) before those claims go into the briefing. The exercise poses this as an open question rather than a promised fix: does the `verifier` catch anything the main agent got wrong? Kwame can compare briefings with and without it. The breakout runs with `./workshop breakout account-intelligence`.